Serving businesses in any vertical, beyond the ecommerce and retail brands its platform was first optimized for, was the long-term vision that Anthony DelPizzo set out for Triple Whale, where he is Director of Product Marketing. Alongside that planned expansion, the company intended to deepen its Claude integration. When Anthropic published its case study, Triple Whale was moving its systems, the main MOI analytics chat among them, from GPT-4 to Claude 3.7.